The GLG plugin for Claude, an expert network plugin in the Claude marketplace, lists 13 tools. In the order its listing gives them, they are Download Call Transcript, Download Library Transcript, RSVP to Event, Expert Profile, Search Experts, Get Call Transcript, Library Event Details, Library Transcript, My Calls, Search Library, My Projects, Search My Calls and My Account.